A secondhand bookshop chain has 20,000 titles to describe, and each description needs a lookup on a remote catalog server that speaks the Model Context Protocol (MCP). The developer would rather submit the work in bulk than send requests one by one, but wonders whether lookups work there and whether they cost extra.

They work. The MCP connector, a beta feature that reaches remote MCP servers without a separate client, accepts `mcp_servers` in Message Batches API requests. MCP tool calls made through the Batches API are priced the same as those in regular Messages API requests. Each request in the batch carries the server and a matching toolset:

```json
{
  "mcp_servers": [
    {"type": "url", "url": "https://mcp.example.com/sse", "name": "example-mcp"}
  ],
  "tools": [
    {"type": "mcp_toolset", "mcp_server_name": "example-mcp"}
  ]
}
```

If an admin has turned the connector off for the organization, each such request gets an `errored` result.